`auto_raise` is a read-only field on spend limits returned by the beta Claude API endpoint `GET /v1/organizations/spend_limits`. It holds the limit's automatic raise, or `null` if there is none. Only a Claude Enterprise member's per-user limit can have one. The raise is set when the member's spend-limit increase request is approved automatically, and Anthropic reverts the limit some time after `expires_at`.

```json
{
  "auto_raise": {
    "expires_at": "2019-12-27T18:11:19.117Z",
    "reverts_to": {
      "amount": "50000",
      "type": "amount"
    },
    "spend_limit_increase_request_id": "spend_limit_increase_request_id"
  }
}
```